**I thought picking Amazon Bedrock meant giving up Claude Managed Agents, since Anthropic doesn't operate it. Is that the trade-off?**

It isn't. Amazon Bedrock is indeed partner-operated, with AWS as the provider, but Claude Managed Agents is available through it.

The constraint to plan around is request size. Bedrock limits requests to 20 MB, compared with 128 MB for Messages on the first-party Claude API. Check Bedrock's documentation for the current figure.

When you look up details, expect two documentation sets: Claude in Amazon Bedrock (`bedrock-mantle`) and Claude on Amazon Bedrock (`bedrock-runtime`). Features and their timing vary by cloud platform, so verify each feature you need on the platform's own page.